When a malware-analysis service moved its Claude calls into a Google Cloud project, its developers wondered how Anthropic would know that the traffic came from their company. The company had been approved for the Cyber Verification Program, one of the Anthropic programs that give approved organizations more access, yet nothing tied the project to that approval.

On Claude Platform, a linked cloud account fills this gap. It is an AWS account, Google Cloud project, or Azure subscription that an organization has proved it administers. Until that proof exists, Anthropic can't tell that a cloud account calling Claude is the organization's own. After linking, programs that the organization is approved for can apply there. The team enters the project's ID in Anthropic's Verification Portal, where organizations request programs, a project admin runs a short setup in Google Cloud, and the portal checks the result.